`REVIEW.md` can redefine the 🔴 Important severity in Claude Code's Code Review. State which classes of finding are Important and which are Nit at most. Escalation is possible too, such as treating any `CLAUDE.md` violation as Important. Some `REVIEW.md` instructions need the root file on a protected default branch. This example is for a backend service:

```markdown
## What Important means here

Reserve Important for findings that would break behavior, leak data,
or block a rollback: incorrect logic, unscoped database queries, PII
in logs or error messages, and migrations that aren't backward
compatible. Style, naming, and refactoring suggestions are Nit at
most.
```